The integration model in the Zoom plugin's `virtual-agent/android` skill opens with two steps for running Zoom Virtual Agent on Android. First, the app hosts the campaign URL in an Android WebView. Second, it injects runtime context through `window.zoomCampaignSdkConfig`. Registering a JavaScript bridge and applying a URL policy follow in the skill's list. The Zoom plugin is a partner-built Claude plugin in Anthropic's knowledge-work-plugins repository.